The operator of an internal code-review bot plans a maintenance evening: shut everything down, edit the current configuration files, unpack the new version, and then deal with any odd parts of the setup. The bot runs on self-hosted Claude Managed Agents, and that plan gets two defaults wrong.

Some setups need extra work at upgrade time, for example a custom sandbox image on Kubernetes or a separate database role for migrations. Two default rules govern that work unless a particular special case says otherwise. The first is about timing: do the extra work while the old release is still running. The second is about location: change settings only in the new release's files.

So the operator checks which special cases apply, finishes them before stopping the old release, and puts each setting change in the new release's files while leaving the old ones unedited.